**Q: I assumed rolling back a Plugin would copy the old version forward as a new release. Is that how `served_version_id` works, and is it only for going backward?**

Nothing is copied. Update Plugin (`POST /v1/organizations/plugins/{plugin_id}`, part of the Plugins API for Claude Enterprise) never creates a Plugin version; it selects among those already stored. The effect depends on which ID you put in `served_version_id`:

- An earlier version rolls the Plugin back.
- A later version, stored but not yet served, starts being served.
- The currently served version stays in place and becomes pinned, so members see no change.

All three cases pin the served version, and pinning cannot currently be undone.